**AuthenticateSDK in the Zoom plugin's Windows example**

`AuthenticateSDK` is the function in the Zoom plugin's Windows Meeting SDK example that submits a JWT (JSON Web Token), received as a `std::wstring`. It calls `CreateAuthService(&g_authService)` to obtain an `IAuthService` pointer, registers the listener with `SetEvent`, and confirms that the token is not empty. Next it stores the token in an `AuthContext` and calls `SDKAuth`. After each SDK call it checks for `SDKERR_SUCCESS` and returns `false` otherwise. With the checks omitted, the calls are:

```cpp
SDKError err = CreateAuthService(&g_authService);
err = g_authService->SetEvent(new MyAuthListener());
AuthContext authContext;
authContext.jwt_token = jwt_token.c_str();
err = g_authService->SDKAuth(authContext);
```